**Can't I just have Claude write the pass/fail criteria for my skill? It seems faster than drafting them by hand.**

Write the first version yourself. Those criteria form an eval, a reusable way to tell whether a skill did a good job, and you are the one who knows what good looks like in your work. Claude Academy's AI Fluency for Scientists (beta) course puts Claude's help second: you draft the eval, and then you use Claude to make it sharper.

The draft does not need to be long. List three attributes of a good output from your skill. After each attribute, add one line that says what passing looks like. That short list is enough to bring to Claude for suggestions.